# Code review: Claude apps gateway image and ingress change

The pull request adds this Dockerfile, an ingress rule that rewrites every request to a canonical hostname by redirect, and a build step that downloads the `linux-x64` build of `claude`.

```dockerfile
FROM registry.example.com/minimal-musl-base
COPY claude /usr/local/bin/claude
CMD ["claude", "gateway"]
```

**C library mismatch.** The base image is musl-based, but the build step fetches `linux-x64`, which needs glibc. Either download `linux-x64-musl` or move to a glibc base. No further libraries have to be added, since the C library is the binary's only dynamic dependency.

**No writable state directory.** The gateway runs as any user, so the user isn't the concern. A minimal image has no writable home, though, and the gateway needs somewhere to write. Set `CLAUDE_CONFIG_DIR` to a path such as `/tmp/.claude`.

**Incomplete command.** The container command should be `claude gateway --config /etc/claude/gateway.yaml`. Mount that file read-only and supply secrets as environment variables. The service should target `listen.port`, which defaults to `8080`.

```dockerfile
FROM registry.example.com/minimal-musl-base
# claude is the linux-x64-musl build
COPY claude /usr/local/bin/claude
ENV CLAUDE_CONFIG_DIR=/tmp/.claude
CMD ["claude", "gateway", "--config", "/etc/claude/gateway.yaml"]
```

**Blocking: the redirect rule.** As written, the host-canonicalization rewrite also applies to the gateway's device-authorization and token endpoints. Claude Code won't follow a redirect on those requests, so developers couldn't sign in and token refresh would fail. An HTTP-to-HTTPS redirect on those endpoints does the same damage. Please make sure that requests to them are never redirected.